# Choosing how a Claude agent reports while it works

Claude Platform offers several ways to keep a person informed during a long task. The right one depends on what should appear on screen and which product runs the agent.

| What you need | What to use |
|---|---|
| A status line per step, with reasoning hidden | Progress updates |
| Claude's reasoning visible too | A summary of the thinking |
| A status line during the time Claude thinks | Thinking titles |
| Exact text partway through, such as code | A custom tool that sends a message |
| Progress of an agent on Managed Agents | Session events |

**Progress updates** are Claude's short notes between tool calls. Their display setting is a beta feature of the Messages API. Reach for them in three situations: the interface falls silent through long runs of tool calls, you want each step labeled without exposing any reasoning, or you changed models and the notes between calls no longer arrive as text.

**A thinking summary or thinking titles** fit neighboring needs. When users should see how Claude reasoned, the summary is the choice, since the progress-update setting leaves reasoning blocks empty. When the wait to cover is the thinking itself, use titles.

**A message-sending custom tool** suits content that must arrive word for word. If a user needs a code snippet before the task ends, define a tool that Claude calls to deliver it.

**Session events** are the route on Managed Agents. An agent there has no `thinking` field, so no display value can be set.